**Tracking where each customer stands in EFS**

A platform that offers Enterprise Frontier Safeguards (EFS) to its customers on Claude Platform needs to know each customer's current status, and it needs a signal when that status may have moved. The current status is stored on the customer's user profile, in the `programs.efs` field. Notice of a possible change arrives at a subscribed webhook endpoint as an event of type `user_profile.program_status_updated`.